University accounts on the physics cluster get a tight home quota, and Lena, the administrator, mounts some volumes so that nothing stored on them can be executed. A researcher wants to drive Claude on one of the group's machines from his laptop, and Lena asks what will be written to disk and where.

He is describing an SSH session in Claude Desktop, which runs Claude Code on a remote machine. The first time he connects, Desktop installs Claude Code and a helper program in this folder on the remote machine:

```
~/.claude/remote/
```

His home directory therefore needs about 1 GB free, and it has to be on a file system that isn't mounted `noexec`. Lena raises his quota to leave that much room and confirms that the home volume doesn't carry the `noexec` option.